The `3-statement-model` command in the financial-analysis plugin of Anthropic's financial-services repository accepts a path to a template file as its argument. The hint for that argument appears in the command file's front matter:

```yaml
argument-hint: "[path to template file]"
```

Claude's next step depends on whether the path is supplied. With a file path, Claude is told to use that file as the template for the 3-statement financial model. Without one, Claude is told to ask the user for their model template.